"libQt5Core.so.5: cannot open shared object file" is one of the common Zoom Video SDK errors on Linux covered by the Qt5 dependencies guide in the Zoom plugin (Anthropic's knowledge-work-plugins repository). The guide's solution is to print the library path variable `LD_LIBRARY_PATH`, then add the SDK's `lib/zoom_video_sdk` directory to it. Setting that directory in the CMake RPATH, the program's own library search path, is the alternative, and the guide recommends it.

```bash
echo $LD_LIBRARY_PATH
export LD_LIBRARY_PATH=$LD_LIBRARY_PATH:/path/to/lib/zoom_video_sdk
```